Streaming messages is the Claude Platform feature that sends a Messages API response piece by piece, so the model's output starts arriving before it is complete. The transport is server-sent events. The incremental pieces, called deltas, include three kinds of content: text, tool use, and extended thinking. With streaming enabled, an application can process output as it comes in, updating its user interface or performing other tasks in parallel.